The integration tests for a knitting-pattern designer run against every cloud its resellers use. One test checks that Claude can size a sweater at `high` effort and then rename the pattern at `low`, and the QA engineer wants a single model for that test everywhere.

The behavior under test is per-message effort, a Messages API beta in which an empty `system` message carries a new `output_config.effort`. Claude Opus 5.5 has the broadest availability: it is on the beta list of the Claude API, both Google Cloud options, both Microsoft Foundry hosting options, Amazon Bedrock, Amazon Bedrock (`bedrock-runtime`) and Claude Platform on AWS.

Two runners-up each miss one list. Claude Fable 5.1 is absent only from Microsoft Foundry (hosted on Azure), and Claude Sonnet 5.6 is absent only from Amazon Bedrock's three-model list. The test sends `mid-conversation-output-config-2026-07-01` as a header, except on `bedrock-runtime`, which expects it in the body's `anthropic_beta` array.